The workspace ID of your new Enterprise Frontier Safeguards (EFS) workspace belongs in each request that EFS should cover on Claude Models on Google Cloud (Anthropic managed). Start using it in the test requests that you send while checking the setup, and continue using it in every later request that needs EFS. EFS, which is in beta, is turned on per workspace and applies to every request to every model in that workspace.